**Do long-running MCP server jobs work in the VS Code extension, or only in the terminal?**

They work outside the terminal too. The feature is called MCP tasks. An MCP task is a long job, such as a report export or a build, that a Model Context Protocol server runs itself while Claude keeps working. MCP tasks can work in the Claude Code VS Code extension and in local desktop app sessions, with two requirements in both places: Claude Code v2.1.331 or later, and a session that fetches feature flags. If the server is a claude.ai connector used in the desktop app, you also need Claude Desktop v18.57950.2 or later. Meeting these requirements makes a task possible, but the server still decides on each call whether to start one.